`azure_resource_name` and `azure_api_key` keep their place in the Claude Office add-in manifest when `azure_base_url` routes the Foundry direct connection through an organization's own gateway.

| Parameter | Value |
| - | - |
| `azure_resource_name` | The Microsoft Foundry resource behind the gateway. Still required. |
| `azure_base_url` | The gateway base URL. |
| `azure_api_key` | The key that the gateway expects as `x-api-key`. |

The last parameter is left out with keyless sign-in, the mode in which each user authenticates with their own Microsoft Entra ID token instead of a shared key.